**Two options in Claude Managed Agents have "self-hosted" in the name. I'm drafting an architecture proposal and need the dividing line between them.**

The line is how much of the service moves to your infrastructure.

Self-hosted sandboxes move the tool calls. The sandboxes that run the agent's tool calls are yours, and Claude still runs on Anthropic's side.

Self-hosted Claude Managed Agents moves the whole Managed Agents service. You host four parts: the API, the agent loop, the storage and the sandboxes.

If your proposal only needs the agent's commands to execute on your machines, it describes self-hosted sandboxes. If it has your team operating the API, loop and storage too, it describes Self-hosted Claude Managed Agents.